**I'm planning to turn on web search for my Managed Agents agent on Amazon Bedrock by updating its tools. Anything I should know first?**

That plan won't work on Bedrock. Neither `web_search` nor `web_fetch` is supported for Claude Managed Agents on Amazon Bedrock (beta), and an Update Agent request with a `configs` entry that names either tool fails with a 400 error.

For other tool changes, the `tools` parameter lists the tool configurations available to the agent, up to 256 of them. It's a full replacement, so the array you send becomes the agent's entire set and should include anything you want to retain. Leave `tools` out to preserve the current set. To remove all tools, send null or an empty array:

```json
{"tools": []}
```

Any MCP server on the agent must still be referenced by an `mcp_toolset` in the resulting `tools`.